Finding out what each delegation cost in a Managed Agents multiagent team calls for finer detail than `session.usage`, which sums the entire team. Listing the session's threads provides it: the primary thread, whose `parent_thread_id` is `None`, is the orchestrator, and the child threads are workers. Each one reports its own typed running total, suitable for production telemetry, in its `usage` field. The Python call below is in the beta namespace and takes `BETAS` as its `betas` value.

```python
threads = list(client.beta.sessions.threads.list(session_id, betas=BETAS))
workers = [t for t in threads if t.parent_thread_id is not None]
worker_dollars = [float(t.usage.list_cost.amount) / 100 for t in workers]  # amount is in cents
```